**Running an MCP tunnel on one VM, or on several**

An operator who has a single machine and wants an MCP tunnel to Claude Platform can run the tunnel stack there in hardened containers. If one host is not enough for availability, copying the identical configuration onto further hosts is supported. The setup that provides this is the Docker Compose reference deployment for MCP tunnels, a research preview feature. It is a starting point: fitting it to the organization's own security requirements remains the operator's job.